**Claude Startup Stack: what's in it, and how do I redeem something?**

The Claude Startup Stack is a set of offers from AI-native companies that are building on Claude. It is one of the membership benefits of Claude Startups, Anthropic's program for early-stage founders. The offers span five areas: sales, design, data, meetings, and engineering. Redemption happens in the Claude Console, where members redeem each offer with a code. A member who wants both a design offer and a sales offer, for example, would redeem each of them there with a code.